Qonto reported that customers delegated transfers as large as €100,000 to its AI agents, with the final approval always the customer's by design. It also reported that one customer's 500-plus monthly invoices were generated in a single batch. According to Anthropic's case study, users never had to learn the platform first, and Allison Pianpanya, Staff Product Marketing Manager for Qonto's AI Lab, said the onboarding barrier "is disappearing entirely."